An organization built on AWS has three routes to prompting Claude directly: Amazon Bedrock, Amazon Bedrock (bedrock-runtime) and Claude Platform on AWS. One on Microsoft's side has Microsoft Foundry, and one on Google's has Claude Models on Google Cloud, in either the Google managed or the Anthropic managed form. All six, plus the Claude API itself, support the Messages API at stable status.